An RBAC (role-based access control) Group in an Anthropic organization comes about in one of two ways: the identity provider provisions it, or it is created directly, such as in the organization's admin settings. The Anthropic Terraform provider reports the first case as `"scim"` and the second as `"direct"`, with no other values available. On the `anthropic_beta_rbac_group` resource, this origin appears in the read-only attribute `source_type`.